To confirm that Cloudflare's `remote-mcp-authless` template still exists, a maintainer of the mcp-server-dev plugin can ask GitHub for the SHA of the template's `src/index.ts`:

```bash
gh api repos/cloudflare/ai/contents/demos/remote-mcp-authless/src/index.ts --jq '.sha'
```

Finding the latest release of the ext-apps package, which the plugin pins at 1.2.2 (last verified in 2026-03), takes an npm query:

```bash
npm view @modelcontextprotocol/ext-apps version
```

Both checks come from `versions.md`, the version-pins reference of the `build-mcp-server` skill in Anthropic's claude-plugins-official repository.